Femi designs an internal dashboard for a logistics firm. He wants each Anthropic Workspace shown with its start date, a marker if it has been retired, and the same color his teammates see in the Anthropic Console.

Three attributes in the `items` list of the `anthropic_workspaces` data source, part of the Anthropic Terraform provider, supply this. `created_at` is an RFC 3339 datetime string for when the Workspace was created. `archived_at` uses the same format for when it was archived, and is `null` if the Workspace is not archived. `display_color` is the hex color code that represents the Workspace in the Anthropic Console.

```hcl
data "anthropic_workspaces" "all" {
  include_archived = true
}

output "archived" {
  value = [for w in data.anthropic_workspaces.all.items : w.name if w.archived_at != null]
}
```

Testing `archived_at` against `null` separates archived Workspaces from active ones.